**Worked example: an unattended search on a ticket-sorting agent**

A developer has an agent, built on the Claude API, that sorts incoming support tickets, along with an eval that scores its answers. She starts a headless run of `/claude-api latency-optimize`, the claude-api skill's latency workflow. Her request names a budget, says that both speed and spend matter, asks the agent to find what it can, and tells it not to wait for her.

**No question tool.** `AskUserQuestion`, the tool normally used to put decisions to the user, turns out to be unavailable, as can happen in headless runs. The usual fallback is one short question at a time. She said not to wait, so the agent states each assumption and continues.

**A safe place to work.** With the user away, the application's files stay as they were. The agent makes and times each change in a copy of the project in a temporary directory and returns every change as a patch file.

**Many candidates.** Several changes look plausible and an eval exists, so the agent reads `shared/latency-optimization/search.md`, the reference for weighing many changes against each other on an eval.

**Timing.** Before the first timed run it reads `shared/latency-optimization/measuring.md` for what to log, percentiles, the comparison of two versions and the probe script. Each candidate is timed beside the current setup within the same run, and all billed runs stay inside her budget.

**The report.** Spend is the subject of the sibling workflow, `cost-optimize`, while `latency-optimize` targets the wait. Because she cares about both, each table in the report file has a column for latency and a column for cost. Where a result depends on paying more, the report shows beside it what the changes that add no cost achieve alone.